A power check for a smaller effect is a useful follow-up after Claude drafts a clinical trial protocol. The prompt is:

```
How does our power change if the effect is smaller than we assumed?
```

The reason to ask is that an effect size taken from a small Phase 1 cohort may be an overestimate. A biostatistician should still confirm the protocol's sample size.